# Decision guide: update the self-hosted Agent Proxy in place, or build a new one?

An in-place update of Claude Code's self-hosted Agent Proxy keeps its account, key path, settings, and certificate authorities (CAs). Three questions decide whether that route is open. In them, the *unit* is the proxy's systemd service file.

**1. Who can change the proxy?** Only root and the proxy's own account may be able to change its program, settings, and request hooks. If some other non-root account controls the proxy, don't update it in place, and don't give it a new Agent Proxy key either.

**2. Is its account limited?** The account must be non-root and serve the proxy alone. It can't have `sudo` or belong to a group that gives root, and that includes a group assigned through `Group=` or `SupplementaryGroups=` in the unit.

**3. Does anything run as root?** The unit and its drop-ins must run nothing as root. Look for `PermissionsStartOnly`, and for any `Exec` prefix that contains `+` or `!`.

| Result | Route |
|---|---|
| All three conditions hold | Update in place |
| Any condition fails | Set up a new proxy on a machine of its own |

On the second route, leave the old proxy running with its account, files, and key until a runner's session has worked through the new one. The exception is an old proxy that may be exposed.

**On either route**, first check the secrets file for an `identity:` entry. With that entry, a newer proxy can allow cloud calls that the current one refuses, AWS writes and secret reads among them. Before you proceed, limit the entry's hosts and the grants of the proxy's cloud identity to what the proxy and sessions need, and set the variable that blocks dangerous cloud calls.